Personalized outreach is the key action at the start of hiring in Anthropic's HR plugin, where a candidate who has been identified and contacted sits in the stage called Sourced. Evaluating basic fit comes next, over a phone or video call, in the stage called Screen. Both definitions come from the stage table of the `recruiting-pipeline` skill, which belongs to the human-resources plugin in the anthropics/knowledge-work-plugins GitHub repository.